`stream.text` has an ordering rule in the Claude API Ruby SDK: call it before `stream.accumulated_message`. Both are helpers on the stream that `client.messages.stream` returns. The second one waits for the end of the stream, and once a stream is consumed, `stream.text` yields nothing. The working order is text first, accumulated message second.

```ruby
stream = client.messages.stream(
  model: :"claude-opus-5-6",
  max_tokens: 64000,
  messages: [{ role: "user", content: "Write a haiku" }]
)

stream.text.each { |text| print(text) }
message = stream.accumulated_message
```